**What should my first message to Claude say if I want a portfolio site?**

I was going to type "make me a portfolio" and attach my resume, but that feels thin.

**Answer:** Cover three things. First, tell Claude to build from your uploaded resume and project files. Second, state your design preferences, including what to avoid. Third, say that you need guidance on deployment, meaning publishing the site live. For example:

```
Build my portfolio as an HTML page from the resume and project files I uploaded.
I want something sophisticated and editorial. Avoid generic layouts, AI-looking
gradients, or too much symmetry. Then walk me through publishing it, with exact
steps that require no coding knowledge.
```

If you have never deployed a website, put that in the prompt too.